**The prefix check ignores sessions, IDs, and users**

The prefix check is the test that Claude models with preserved thinking, including Claude Mythos 5.2 and Claude Opus 5.5, apply to thinking blocks sent back in a request. Its only input is content: whether `system`, `tools`, and the messages before a block match what was recorded when the block was produced. Sessions, IDs, and users play no part. A fork of the conversation passes, and so does a brand-new request carrying the same content.